**Use a different login versus Continue with Claude**

**Use a different login** and **Continue with Claude** are the two choices in the dialog box that Claude displays when someone adds a connector, in the beta of signing in with Claude. They differ in one parameter of the request that Claude sends the developer. **Continue with Claude** includes `idp_hint=claude`, a request to sign the person in with Claude and bypass the developer's login form. **Use a different login** sends the request without that parameter.